**`SetupAudioFeatures()` in the Zoom plugin's Windows Meeting SDK example**

`SetupAudioFeatures()` is the example function in which the partner-built Zoom plugin sets up audio for the Zoom Windows Meeting SDK. It calls `meetingService->GetMeetingAudioController()` and exits with an error message if the pointer is null. It then registers a listener through `SetEvent` and connects to VoIP with `JoinVoip()`, comparing the returned `SDKError` to `SDKERR_SUCCESS`.

```cpp
IMeetingAudioController* audioCtrl = meetingService->GetMeetingAudioController();
if (!audioCtrl) {
    std::cerr << "Failed to get audio controller" << std::endl;
    return;
}

audioCtrl->SetEvent(new AudioEventListener());

SDKError err = audioCtrl->JoinVoip();
if (err == SDKERR_SUCCESS) {
    std::cout << "[AUDIO] Joined VoIP successfully" << std::endl;
}
```